The claude-api skill can help set up a research agent. Anywhere the skill is available, asking "Build a deep research agent for my industry" has Claude walk the developer through configuring Claude Managed Agents. Anthropic says this makes long-running research a few prompts rather than a custom project. In Claude Code, the walkthrough can also be run directly:

```
/claude-api managed-agents-onboard
```